**I was reading about the Code with Claude discussion with the founders from Clay, Emergent and CFO Silvia. Am I right that its premise is that founders building on AI are betting on more than their own product?**

Yes. The description of that session, which features Varun (Clay), Madhav (Emergent) and Shain (CFO Silvia), opens with this claim: "Every AI-native founder is betting on two things at once: the product they're building and where the models will be in six months." The product is the first bet. The second is a forecast of where the models will stand half a year out, and according to the description a founder holds both at the same time.